To simulate a live incident using a past one, Claude is given nothing but the alert or first message that started it. From that input it runs the `triage` skill in read-only fashion and writes the diagnosis it would have posted in the channel. An incident that ran long calls for a second output, the >30-minute update, judged by the story-so-far spec from step 6a of `triage`. This replay procedure belongs to Phase 3, Validate, of the `oncall-setup` skill in Anthropic's oncall-kit repository.